**Q: For a landscape analysis I need trials registered outside ClinicalTrials.gov too. I believe Amass pulls in international registries. Can you confirm?**

That's right. TrialCore, the clinical trials dataset in the Amass Connector, holds 1.2M+ clinical trials according to the connector's Claude marketplace listing. They come from ClinicalTrials.gov and from international registries. The registries named are ChiCTR, CTRI, EU-CTR, JPRN and IRCT, and the listing adds "and more," so those five are not the full set. Amass also says the trials are linked to drugs, diseases, publications and regulatory outcomes. Clinical trial landscape analysis is one of the workflows that the listing names for the connector.